**The two causes of `repository_limit_exceeded`**

`repository_limit_exceeded` has two possible causes in the Claude Tag API, a beta restricted to Claude Enterprise organizations, and both return status `400`. In the first, an update adds an entry to a list that would then exceed 1000 entries. In the second, the Bundle would end up with access in more GitHub accounts, or to more repositories within one account, than a Bundle can hold. Send a list that fits the limits. An `owner/*` entry in `repositories`, the write access list, grants an entire GitHub organization.